# How to start a Claude Managed Agents session with curl

A session is created from a saved agent and an environment, which defines the container configuration. Managed Agents is a beta part of the Claude API, so the request carries a beta header.

**1. Send the request.** POST to `/v1/sessions` on `api.anthropic.com`:

```bash
curl https://api.anthropic.com/v1/sessions \
    -H 'Content-Type: application/json' \
    -H 'anthropic-version: 2026-10-21' \
    -H 'anthropic-beta: managed-agents-2026-04-01' \
    -H "Authorization: Bearer $ANTHROPIC_API_KEY" \
    -d '{
          "agent": "agent_011CZkYpogX7uDKUyvBTophP",
          "environment_id": "env_011CZkZ9X2dpNyB7HsEFoRfW",
          "initial_events": [
            {
              "content": [
                {"text": "Where is my order #1234?", "type": "text"}
              ],
              "type": "user.message"
            }
          ],
          "title": "Order #1234 inquiry"
        }'
```

**2. Check the four body fields.** `agent` names the agent by ID, and a bare ID string pins the latest version for the session. `environment_id` selects the environment, and `title` labels the session. The opening message from the user travels in `initial_events` as an event of type `user.message`, whose `content` array holds a text block.

**3. Read the response.** HTTP 200 brings back an object with `"type": "session"` and an `id` that begins with `sesn_`, such as `sesn_011CZkZAtmR3yMPDzynEDxu7`. Beside those you get `agent`, `environment_id`, `status`, `title`, `resources`, `outcome_evaluations`, `budget`, `async_tools`, `metadata`, `stats`, `usage`, `vault_ids` and `deployment_id`, among other fields. The sample response for this call shows `status` as `"idle"`.

**4. Expect an object in `agent`.** You sent a string, but the response expands it into the whole definition: `id`, `name`, `description`, `version`, `model`, `system`, `tools`, `skills`, `mcp_servers`, `execution_identity` and `multiagent`. Reading `agent.version` tells you which version the session was pinned to.